**The Shopify Black Friday webinar is on claude.com, so I assume whatever Farhan Thawar says there is Anthropic's official position. Right?**

No. The listing for "Engineers, agents, and Black Friday: what Shopify learned at peak" carries an explicit disclaimer: "The speaker's views are their own and don't represent Anthropic." The webinar, dated December 3, 2026, is one session in the Guest Lecture Series on Engineering Leadership, and its featured speaker, Farhan Thawar, is VP and Head of Engineering at Shopify. What he says about Shopify's systems, people and agents during the Black Friday weekend should be attributed to him and not to Anthropic.